**Can one member export another member's claude.ai chats?**

Enabling exports on a claude.ai Team or Enterprise workspace gives no member access to a colleague's conversations. Every download is limited to the history of the person requesting it. A workspace owner preparing members to move their chats into Claude Desktop on third-party (3P) gets this per-member scope from the member data export setting, labeled **Allow members to export their own data**.